Structure & Identity and Access are the second and third parts of "Deploying Claude Enterprise with confidence", a course on Claude Academy. Each has two lessons. Structure & Identity contains "One organization or many" and "Your groups". Access, which follows it, contains "Surfaces each group gets" and "Connectors". The Governance part comes after both.